**If Claude is doing the statistical checking, it shouldn't matter whether I know the field. Can't I start with any paper?**

Your expertise does matter, so start with papers in your own field. When you use Claude in Claude.ai to verify a paper's statistics against its raw data, domain knowledge helps you discern what is plausible, and it works in both directions. If Claude flags an issue, you can judge whether it is a real error or a misunderstanding of field-specific practice. If Claude says everything checks out, you can assess whether it tested the right assumptions. Verifying papers in an area you know is also a quick way to pick up best practices for working with Claude.